A developer building a warehouse assistant on Claude Managed Agents (beta) wrote a custom tool that adjusts stock counts. She attached a permission policy, a rule that controls which tool calls can run, yet her code still changes stock every time the agent asks.

The cause is where the tool executes. Custom tools run inside your own application, so the policy only takes effect if your code reads each call's outcome first. That outcome is the `evaluated_permission` value on the `agent.custom_tool_use` event. Java and PHP name it `evaluatedPermission`, and C# and Go name it `EvaluatedPermission`.

The value is one of three strings. `allow` means execute the tool and return its result. `ask` means approve or deny first. `deny` means skip the call. Her handler should branch on this value before it touches the inventory database.